**Which GKE maintenance exclusion should I set to freeze upgrades while I migrate our Managed Agents sandboxes?**

Pick it by your current GKE version:

| GKE version | Exclusion |
| --- | --- |
| 1.35, or a 1.36 patch from 1.36.3-gke.1767000 | `no_minor_upgrades` |
| An earlier 1.36 patch, or 1.37 | `no_upgrades` |

A maintenance exclusion holds GKE's automatic upgrades, which otherwise replace the Agent Sandbox add-on's `v1alpha1` API with `v1beta1`. That gives you time to move your self-hosted Claude Managed Agents sandboxes to the new API. GKE limits how long a `no_upgrades` exclusion can last. With either type, complete the move before the exclusion ends.